Older memory entries disappearing, or losing some of their lines, can be expected for members of an organization with the new unified Claude experience turned on. Pausing memory doesn't shield them, and neither does having been saved before the policy existed; what counts is going without an update for too long. The cause is the organization's custom data retention period, which reaches Claude memory whenever it covers chats. Project memory falls outside it and goes only when the project is deleted. Content flagged by trust and safety systems, or required by law, may still be kept.